`@anthropic-ai/google-cloud-sdk` is the npm package that gives TypeScript projects `AnthropicGoogleCloud`, the SDK client for Claude Models on Google Cloud (Anthropic managed). The client is in beta.

```bash
npm install @anthropic-ai/google-cloud-sdk
```

In Python, the same client comes from the `anthropic` package, installed with `google_cloud` in brackets:

```bash
pip install -U "anthropic[google_cloud]"
```

After either install, the client resolves your Google credentials and builds the base URL for you.